**Q: I teach middle school math and use the check-for-understanding skill that comes with Claude for Teachers. Does anything check the questions before I see them?**

Yes. The k12-check-for-understanding skill, in Anthropic's GitHub repository anthropics/k12-teacher-skills, includes a reference file, `references/verification.md`, that Claude is told to read in full at Step 6. That step comes after both files, the student handout and the teacher guide, are written and before either is shown to you. It instructs Claude to run two checks, Gate A and Gate B, on every item. An item that fails is fixed and the files are rewritten before anything is delivered. You aren't meant to see the process: the skill rules out narration such as "I checked and found…".